Pulling balances, positions, tax lots, gains, transactions, money movement, alerts or the accounts themselves from the custodian Schwab means handling answers with features specific to Schwab. Anthropic's Claude for Financial Advisors plugin divides the guidance in two. Which fields get filled and what status comes back are matters for each read's own instructions. Rules about what is peculiar to Schwab's responses live in a separate file of the anthropics/claude-for-financial-advisors repository on GitHub, named `providers/schwab/read-accounts.md`.